A Claude Enterprise dashboard that shows nothing but the allowed IP ranges is covered by the narrower read scope, `read:ip_allowlist`. When the same tool must also see other organization data, the scope that grants the list plus that data is `read:org_audit`. Changing the ranges is outside both. On an Enterprise Admin API key used with the beta IP allowlist Admin API, replacing the list requires the third scope, `write:ip_allowlist`.